**`defer_loading: true` for tools known up front**

Setting `defer_loading: true` on a `tools` entry withholds that tool from the model until a `tool_addition` block surfaces it. On the Claude Messages API, this is the right pattern for a tool you know at the first request but don't want to offer yet. Defining by value, meaning sending the full definition in a system message under the `inline-tools-2026-09-15` beta, is only for tools unknown at the first request or changed later. Tool changes need a model that supports mid-conversation system messages. A deferred `get_weather` is surfaced with:

```json
{
  "type": "tool_addition",
  "tool": {"type": "tool_reference", "name": "get_weather"}
}
```